**`type_` and prototype lookup in the TypeScript SDK**

`type_` is what the browser toolset's `type` member is called in a TypeScript driver, that is, a subclass of `BetaAbstractBrowserToolset20260801` in the beta browser toolset. Like every other member, it has to be declared as a class method. The TypeScript SDK locates a driver's members on the class prototype, which is why arrow-function fields are ruled out for `type_`, `navigate`, `screenshot` and the rest.